A video studio's agent comes with a bundled script that renames and sorts clips. The developer wrote her own code to fetch and unpack the bundle onto her render machine, and now the agent's attempt to run the script fails because the file is not marked as runnable.

The bundle is a skill, and in Claude Managed Agents (beta) a skill can contain executables that the agent runs directly. On self-hosted sandboxes, the prebuilt workers, both the `ant` CLI worker and the SDK workers, keep the executable permissions recorded in the skill bundle when they extract it. Anyone who downloads skills with their own code has to set those permissions themselves.

She can let a prebuilt worker do the extraction, or fix the permission after her own download, here for a skill named `clip-sorter`:

```bash
chmod +x /workspace/skills/clip-sorter/sort.sh
```